One line changed in the login code of a beekeeping hive journal: the developer edited the list of requested scopes, hoping to renew users' Claude identity without another visit to Claude. She has not touched the app's settings and wonders whether the edit is enough.

A refresh token from Sign in with Claude (beta) takes two preparations, and the setting comes first. On the app's **Permissions** tab, she turns on **Offline access**. Then, in Step 1, where the back end starts the authorization, she adds `offline_access` to `scope`:

```python
"scope": "openid email offline_access",
```

Beekeepers will notice a difference. The approval page now asks each user to let the app keep this access without signing in again. The response to the Step 3 code exchange then adds a `refresh_token`, which lets the app get new ID tokens later.